**Q: Our team handles clinic visits, hospital admissions and some obstetrics. Which of those is the Claude for Healthcare ICD-10-CM Coding Skill suited to?**

Clinic visits are the fit. The ICD-10-CM Coding Skill was written for and validated on outpatient encounter coding: primary care, ambulatory follow-ups and minor injury visits.

Your other two areas fall outside what it specifically covers. Inpatient-specific conventions, namely POA (present on admission) indicators and DRG (diagnosis-related group) considerations, are not specifically covered. Neither are specialty regimes with heavy 7th-character logic, meaning rules that govern a code's seventh character; the skill's README names poisonings/adverse effects and obstetrics. Even for outpatient work, the plugin as a whole is experimental and not validated for clinical use, and the skill does not replace certified coder review.